The issue and check steps of **Replace your own CA** also serve to return a Claude Enterprise MCP tunnel to your old certificate authority (CA), provided it is active with more than 90 days left. On Helm, set `certificates.caSecret` to the old name, run setup, and check against the old `ca.crt`. On Docker Compose, repeat both steps with the old CA's files, including the copy to each added host. Finish before anyone revokes the new CA, and don't revoke the old one. Afterward, revoke the unused certificate and, on Helm, delete the new Secret.